Mixing last-twelve-months (LTM) figures for some peers with fiscal-year (FY) figures for others fails the pre-delivery review of a comps workbook, since every company must be on the same basis, either all LTM or all FY. The review also asks that margins be logical and that multiples be reasonable, which it calls sanity checks. Both conditions appear in the quality checklist of `/comps`, the comparable company analysis command in Anthropic's GitHub repository anthropics/financial-services.